`production_day` on the claude-for-manufacturing pulse day record is a required date giving the production day the record covers. It is determined by the site's day-boundary rule from `## Plant context`, and it is not the calendar day on which the run happened. A companion required string, `day_boundary`, states the convention that was used, for example that third shift belongs to the day it started.

```yaml
production_day: 2026-08-30
day_boundary: "day starts 07:00; third shift (23:00) belongs to the day it started"
run_timestamp: 2026-08-31T04:12:00-04:00
```